**WebView URL policy in Zoom's Virtual Agent samples**

The WebView URL policy in Zoom's Virtual Agent samples for Android and iOS splits URL handling between two destinations: in-app browsing and the system browser. A WebView is the component that displays web content inside a native app. This split is named as a confirmed pattern in Samples Validation, a reference file belonging to the virtual-agent skill of the Zoom plugin, a partner-built Claude plugin in the anthropics/knowledge-work-plugins repository.